Gustavo is hand-writing JSON to test the suggestions of a Model Context Protocol (MCP) server. He has the prompt and the half-typed value ready, but he is unsure how to state the protocol version and which client is calling.

That information appears in `_meta`, a `RequestMetaObject` that is a required parameter of `completion/complete`, the request for completion options. The examples in the MCP 2026-07-28 schema fill it with three keys:

```json
{
  "io.modelcontextprotocol/protocolVersion": "2026-07-28",
  "io.modelcontextprotocol/clientInfo": {
    "name": "ExampleClient",
    "version": "1.0.0"
  },
  "io.modelcontextprotocol/clientCapabilities": {}
}
```

Every key begins with `io.modelcontextprotocol/`. The first holds the protocol version, the second gives a client name and version, and the third is an empty object in these examples. Gustavo places this object under `params._meta`, next to `ref` and `argument`.